**Files vanished after resuming a paused Skill**

*I resend the response after `pause_turn` with the same Skills list, but the files Claude made earlier in the turn are gone. Why?*

Most likely the follow-up request left out the container ID. `pause_turn` is the stop reason the Claude Messages API returns when it pauses a long-running Agent Skills operation. If the continuing request has no container ID, it runs in a new container, and files from earlier in the turn are lost. Put the ID in the same `container` object as the Skills. In Python, that argument looks like this:

```python
container = {
    "id": response.container.id,
    "skills": [
        {
            "type": "custom",
            "skill_id": "skill_01AbCdEfGhIjKlMnOpQrStUv",
            "version": "latest",
        }
    ],
}
```

`response` here is the paused response you are continuing from.